A tone instruction in the prompt is the way to make Claude Opus 4.8 sound warmer or more conversational. Left to its tendencies in long-form writing, the model is direct and opinionated and uses minimal validation-forward phrasing. For a product whose voice is friendlier than that, add text such as:

```text
Use a warm, collaborative tone. Acknowledge the user's framing before answering.
```